**When a Zoom join token is expired, malformed or missing**

OBF tokens (App Privilege Tokens) expire, so a Zoom Meeting SDK for Web app whose join token is rejected should look at the expiration first. After that, the Zoom plugin's error-code reference in Anthropic's knowledge-work-plugins repository advises verifying the token format, and creating a fresh token when the old one has lapsed. These checks answer a response that has `meetingStatus` 3 and says the OBF or ZAK token (a ZAK being the user's token) is not provided or invalid. That response is error 4013, named USER_LEVEL_TOKEN_NOT_HAVE_HOST_ZAK_OBF.